An online language school runs a nightly script that lists IAM users and attaches a Deny policy to each new one. The goal is to stop tutoring apps from calling Claude on Amazon Bedrock with long-lived keys, but users created during the day slip through until the script runs.

A service control policy (SCP) in AWS Organizations replaces the script. When the policy that blocks long-term bearer tokens (Amazon Bedrock API keys) is attached as an SCP to a member account, it blocks the tokens of every IAM user in that account, including users created later. This matters because the Amazon Bedrock console makes a new IAM user for each long-term token.

The policy holds two Deny statements: `bedrock-mantle:CallWithBearerToken` with `bedrock-mantle:bearerTokenType`, and `bedrock:CallWithBearerToken` with `bedrock:bearerTokenType`. Each sets `Resource` to `*` and uses `StringEquals` to match `LONG_TERM`.